A woman who sells handmade ceramics online likes the idea of AI agents browsing her product page, but she worries about one placing an order or triggering a payment that cannot be undone. She wants to know where to draw the line before her developer starts work.

The build plan from WebMCP Evaluator includes a part for this, the "Do-not-expose list." WebMCP Evaluator is a plugin in the Claude marketplace that reviews one public HTTPS page for readiness for AI agents. Its do-not-expose list names actions that agents must not be given, such as payment, ordering, or anything irreversible. After the plugin reviews her product page, she passes that list to her developer as the set of actions to leave out when tools for agents are built.